Someone who wants to track data in a connected platform, such as Snowflake or BigQuery, can start by asking Claude a question in plain language. Claude then builds a dashboard and keeps it up to date as the data changes. Anthropic calls this feature Claude Dashboards and made it available in beta on October 8, 2026.